**`mcp_tool_listing` on follow-up requests**

The `mcp_tool_listing` block, which records the tools that the Claude Messages API fetched from an MCP connector server, also serves later turns after a server is added mid-conversation (beta). Return the assistant message unchanged and keep sending both beta headers: `inline-tools-2026-09-15` and your one `mcp-client` header (`mcp-client-2026-09-15` or `mcp-client-2026-11-21`). The API then takes the tool list from the block and does not ask the server again. A developer who prefers to set the list directly can pin the MCP server's tool list.